"File not found" is what a community theater's cue-sheet assistant reports each time a stage manager asks for a fresh sheet for a new production. Its developer checks that every requested location is an existing file before doing anything else.

One rule cannot serve all commands of Claude's text editor tool (`str_replace_based_edit_tool`, used through the Messages API), because `path` plays a different role in each:

| Command | What `path` names |
|---|---|
| `view` | a file or a directory to look at |
| `str_replace` | the file to modify |
| `insert` | the file to modify |
| `create` | where the new file should be created |

The application, which runs these commands itself, should read `command` first. The existing-file check suits `str_replace` and `insert`, `view` must also accept directories, and `create` points at a destination for a new file.